**Renamed a tool on my MCP server, but the Claude directory still shows the old name**

*Deployed the rename this morning. The listing hasn't changed. Does it sync on a delay?*

Waiting won't fix it, because the tool names displayed on a Claude directory listing are stored as part of the listing details. There are two separate steps. Adding, changing, or removing tools on your listed MCP server only takes a deployment to the server, which you've done. To make the listing show the new name, submit a listing edit from the developer portal at claude.ai/directory/manage. A reviewer has to approve that edit, so the displayed names change only after approval.